**A starting map for someone new to AI**

Rosa manages a small bakery and has begun using an AI assistant for supplier emails. She keeps bookmarking random blog posts about how these tools function, but the pile has no order, and she can't tell which explanations come first.

Claude Academy's "How AI works" collection fits her goal, because its purpose is to teach how AI models work and it comes already sorted. The collection has three parts. "Learning the basics" comes first, followed by "Capabilities and limitations," and then "Going deeper." Rosa can begin with the basics, move on to what models can and cannot do, and finish with the deeper material on tokens and context. The collection is at https://academy.claude.com/collections/how-ai-works.